The `budget-pacing` skill is included in the Supermetrics Ads & Marketing Analytics plugin, which is listed in the Claude marketplace. It measures month-to-date spend against budget across ad platforms and adds a month-end forecast for each channel. The skill is analysis only. Its listing suggests using it for requests such as "budget pacing" or "are we on track with spend".